**`/branch` and `/copy N` in Claude Code**

`/branch` is the name that Claude Code 2.1.77 (March 17, 2026) gave to the command formerly called `/fork`, and `/fork` kept working as an alias. In the same version, `/copy` began to accept an optional index, so `/copy N` copies the Nth-latest assistant response. This example copies the second-latest one:

```
/copy 2
```